A document fetched from real Glean comes back without its text unless the caller explicitly asks for it. A compatible backend may behave differently and return the content every time, so a request that yields text there can yield none on Glean itself. For the enterprise-search skill in anthropics/claude-tag-plugins, the explicit way to request full text from `/rest/api/v1/getdocuments` is the value `DOCUMENT_CONTENT` in the `includeFields` array:

```json
"includeFields": ["DOCUMENT_CONTENT"]
```